**In my Claude tool-use loop I tidy up the assistant turn before resending it. Empty thinking blocks are safe to drop, surely?**

They aren't. With tool use on the Claude API, return every `thinking` and `redacted_thinking` block from the assistant turn precisely as it arrived. That rule covers blocks whose `thinking` field is empty.

Review your type filters as well. If your application selects content blocks by type before resending, the filter must let through both `thinking` and `redacted_thinking`. One that matches only `thinking` loses the redacted blocks.

When the thinking blocks in a request don't match what the API returned, the request can fail with a 400 `invalid_request_error` stating that these blocks in the latest assistant message cannot be modified.